**Code review after AI-generated code: the view from cubic**

When AI tools made it faster to generate features, the slow step in software development moved elsewhere. Allis Yao, co-founder of the AI-powered code review platform cubic, put it this way: "Code review became the biggest bottleneck for engineering teams." She explained that the question used to be how quickly a feature could be written. With autogenerated code, in her account, attention turns to quality, which she broke into three checks: whether the architecture is sound, whether the code is bug-free, and whether it does what was intended.

Anthropic's customer case study on cubic, a company that builds on Claude, identified two problems that followed from this shift. The first was capacity. Traditional review processes had been designed for human-written code, and they couldn't handle AI's rapid output. The second, which the case study called more concerning, was trust. Developers began accepting AI-generated code without proper review because they assumed it was correct. Together these produced quality and oversight problems that existing tools couldn't address.

Looking ahead, cubic expects the traditional boundaries between writing code and reviewing it to blur as AI changes development workflows. The case study also notes that AI is enabling more people to write code, non-developers among them, and that this raises the need for effective review tools. cubic believes that code review will remain essential even as AI becomes more sophisticated. Its reason is that software development requires collaboration and shared understanding across teams.